Sunita is adding a tool to her team's server that cannot finish without the caller's GitHub username, and she wants the exact message to send back when it is missing.

The Model Context Protocol (MCP) proposal SEP-2322, "Multi Round-Trip Requests" (created 2026-02-03, Final), has the server answer the `tools/call` like this:

```json
{
  "jsonrpc": "2.0",
  "id": 2,
  "result": {
    "resultType": "input_required",
    "inputRequests": {
      "github_login": {
        "method": "elicitation/create",
        "params": {
          "mode": "form",
          "message": "Please provide your GitHub username",
          "requestedSchema": {
            "type": "object",
            "properties": { "name": { "type": "string" } },
            "required": ["name"]
          }
        }
      }
    },
    "requestState": "foo"
  }
}
```

The `id` matches the original call. `"input_required"` marks the request as incomplete, `github_login` is a key the server chose for its elicitation request (a question for the user), and `requestState` is a string the client returns on its retry. The current MCP specification takes precedence over this finalized SEP.